**Renaming a custom tool before adopting async tools**

An application may already define its own tool called `wait`. To use async tools in the Claude API, where a slow call is answered right away and its output is sent later, that custom tool needs a different name. There are two reasons. It doesn't satisfy the requirement for a wait entry on requests whose `messages` carry running or late results, and it can't share `tools` with the entry that does. That entry is the wait tool of type `wait_20261101`, whose name is `wait`, used with a model that supports async tools:

```json
{ "type": "wait_20261101", "name": "wait", "max_wait_seconds": 600 }
```